**Which content types can my tool hand back to Claude?**

*I'm designing a result builder shared by all my tools and want the full list.*

In the Claude API, the `content` of a `tool_result` block (your answer to a tool call) is either a plain string or a list of blocks. Four block types are accepted in the list: `text`, `image`, `document` and `search_result`. A caption can accompany a `text/plain` document, or a base64 JPEG as here:

```json
{
  "type": "tool_result",
  "tool_use_id": "toolu_01A09q90qw90lq917835lq9",
  "content": [
    { "type": "text", "text": "15 degrees" },
    {
      "type": "image",
      "source": {
        "type": "base64",
        "media_type": "image/jpeg",
        "data": "/9j/4AAQSkZJRg..."
      }
    }
  ]
}
```

Give your builder a stricter path for members of the computer use and browser use toolsets. Their results may hold only `text` and `image` blocks, and a browser use result may add one `browser_state` block.